Routing questions are easy for a circuit-board design helper on Claude Opus 5.5, but power-supply reviews deserve more reasoning. Its developer raises the top-level `effort` setting whenever a review begins, and each time the long design discussion gets processed again uncached.

A top-level `effort` change invalidates the messages cache, the stored prefix that covers the conversation history. The Claude API offers per-message effort for this case, in beta as `mid-conversation-output-config-2026-07-01`. The app leaves the top-level setting untouched and appends a system-role message with empty content:

```json
"messages": [
  ...history,
  {"role": "system", "content": [], "output_config": {"effort": ...}}
]
```

Later turns run at the new effort, and the messages cache survives. The message should go after everything already sent and stay there on later requests. Claude Opus 5.5 is among the supported models, though availability also depends on the platform.